**How the vendored httpx-aiohttp files compare with upstream**

Each file of httpx-aiohttp vendored in the Anthropic SDK for Python begins with a provenance header that Anthropic PBC added in 2026. Below that header, `__init__.py` and `client.py` are byte-identical to the files in the upstream `httpx_aiohttp-0.2.0.tar.gz` sdist. The third file, `transport.py`, differs only by the changes listed under Modifications in the directory's NOTICE.md. That NOTICE.md also records sha256 hashes for the sdist and for its three files.